**`spire-server entry create` for a Kubernetes pod**

`spire-server entry create` adds a SPIRE registration entry, which maps runtime selectors to a SPIFFE ID. For a Kubernetes pod that calls the Claude API through Workload Identity Federation, the selectors are typically the namespace (`k8s:ns`) and the Kubernetes service account (`k8s:sa`). The `NODE_UID` placeholder in the parent ID is replaced with the node's UID, which the first command prints.

```bash
kubectl get node <node-name> -o jsonpath='{.metadata.uid}'

spire-server entry create \
  -spiffeID spiffe://prod.example.com/ns/inference/sa/worker \
  -parentID spiffe://prod.example.com/spire/agent/k8s_psat/prod-cluster/NODE_UID \
  -selector k8s:ns:inference \
  -selector k8s:sa:worker
```